The `az ad app create`, `az ad app update` and `az ad sp create` commands, run in that order in bash, register the Claude API token audience in Microsoft Entra ID for Workload Identity Federation. The first creates the app registration and captures its ID. The second sets the identifier URI and requests v2.0 access tokens. The third creates the service principal.

```bash
APP_ID=$(az ad app create --display-name claude-api-federation --query appId -o tsv)

az ad app update --id "$APP_ID" \
  --identifier-uris "api://$APP_ID" \
  --set api.requestedAccessTokenVersion=2

az ad sp create --id "$APP_ID"
```